The board-minutes skill, in the corporate-legal plugin of Anthropic's claude-for-legal repository, tells non-lawyer users where to find an attorney, solicitor, barrister or other authorised legal professional before adopting minutes. It advises contacting the professional regulator for a referral service. That is the state bar in the US, the SRA or Bar Standards Board in England & Wales, the Law Society in Scotland, Northern Ireland, Ireland, Canada or Australia, or the equivalent body in the user's jurisdiction.